Automatic searching of the employee handbook and policy documents, with citations precise down to the document, section and page number, depends on having a knowledge base connected to Anthropic's human-resources plugin. Under that condition, the plugin's policy-lookup skill directs Claude to run the search itself and give those citations. The skill file refers to this connector by the placeholder `~~knowledge base`.